During a lunchtime demo of a board-game rules assistant, a developer shows Claude merging the agent's duplicate notes into a cleaner memory. A curious colleague asks whether this cleanup step has a different HIPAA status from the rest of the agent setup, and the presenter doesn't want to guess.

The step on screen is a dream, a research preview feature of Claude Managed Agents on the Claude API. It reads a memory store alongside past session transcripts and produces a separate, reorganized store.

Its status is plain: dreams are not eligible for HIPAA. The ineligibility isn't peculiar to dreams either, since it applies to all Managed Agents sub-features. The accurate reply to the colleague is therefore that the status is the same throughout, and that leaving dreams out wouldn't make the other Managed Agents sub-features eligible.